**Who can edit org-wide instructions for Claude? Can regular members at least read them?**

Only Owners and Primary Owners can work with organization instructions, the custom instructions Claude follows for a whole organization in chat, Claude Cowork, and Claude Code. The feature exists on Claude Team and Enterprise plans, and you need at least an Owner role to configure it.

Members below Owner can't read them either. Viewing is restricted the same way as editing: only Owners and above can see or change the text. If you aren't an Owner and want to know what the organization instructions say, or want something added, you'll need to ask an Owner or Primary Owner on your plan.